**I assume a missed deadline keeps showing up in the clinic report until somebody actually deals with it?**

Correct. In the `/deadlines` skill of the legal-clinic plugin from anthropics/claude-for-legal, a deadline whose due date passes without being marked complete moves to `status: overdue`. From then on it appears in every report until someone explicitly resolves it. Overdue deadlines do not auto-close, however long ago the date was. The skill ties this design to the stakes involved: the supervising attorney is on the hook when a deadline is missed, so overdue items are meant to stay visible.